Tomás has contributed to Model Context Protocol (MCP) repositories and has sponsors lined up for a more senior role. He was about to message a project leader privately and ask for permissions.

The MCP advancement process handles this in five steps:

1. Tomás or a sponsor opens an issue in the specification repository (github.com/modelcontextprotocol/modelcontextprotocol) using the nomination template, with links to the contributions that meet the role's requirements.
2. Sponsors confirm their support in the thread.
3. A 7-day community comment period runs.
4. The approving body decides and records the outcome in the thread.
5. Access is provisioned through the access repository (github.com/modelcontextprotocol/access), and the new role-holder completes onboarding.

His first task is therefore to gather links to his contributions. Access arrives only at the last step, after the comment period and the recorded decision.